Out of habit, Yusuf, a sales analyst on an Enterprise plan, leaves every integration he has ever tried switched on in Claude, even when the task is only editing a long report. He wants as much room as possible for the report itself. The place to look is his tools and connectors. These features are token-intensive, which means they take up part of the context window, the token capacity Claude has for a conversation. Being mindful of how many are active helps maximize the available context on paid Claude plans (Pro, Max, Ultra, Team, Enterprise). Before his editing session, Yusuf can keep active only the tools and connectors the task calls for. Context is managed automatically for most conversations when code execution is enabled, and limiting active tools and connectors is an optimization he can make on top of that.